The prerequisites for prompt engineering with Claude are three items that Anthropic's guidance takes as given. The first is a clear definition of the success criteria for the use case, stating what counts as a good result. The second is some way to test empirically against those criteria, so that a change to the prompt can be checked. The third is a first draft prompt that the developer wants to improve. The prompting guidance is written for someone who already has all three.